**`/agents` in Claude Code**

What `/agents` does depends on the Claude Code version. In releases after v2.1.197, it prints a reminder: ask Claude to create or manage subagents, or edit `.claude/agents/` or `~/.claude/agents/` directly. Subagents are the agents that Claude delegates side tasks to. On v2.1.197 and earlier, the same command opens an interactive interface for creating and managing subagent configurations.